Before each Claude Code session, Tomás unsets his GitHub token by hand so that scripts Claude runs can't print it. The habit has a cost: `gh` then has no token when Claude tries to open a pull request.

Claude Code's `sandbox.credentials.envVars` setting offers two modes, and Tomás has been imitating the wrong one. With `"mode": "deny"`, Claude Code removes the variable from the environment that sandboxed commands start with, which is what his manual unset does. With `"mode": "mask"`, Claude Code sets the variable to a per-session sentinel, a stand-in value. The sandbox proxy then substitutes the real value on outbound requests, so tools such as `gh` and `npm` keep authenticating.

Tomás adds `{ "name": "GITHUB_TOKEN", "mode": "mask", "injectHosts": ["api.github.com"] }` to his user settings. Substitution runs only through the proxy, so he also sets `sandbox.network.tlsTerminate` and allows `api.github.com` in `sandbox.network.allowedDomains`.